Storing a skill beside the package it describes, or in a plain `skills/` folder that has no `.claude` parent, keeps it out of discovery in Claude Managed Agents (beta). For the first case there is one exception: a skill in a package subdirectory's `.claude/skills` may still surface once the agent reads files in that subtree. To have a skill announced when a cloud session starts, put its directory in the mounted GitHub repository's root `.claude/skills`.